**We deploy the Claude Enterprise MCP tunnel through Kustomize. Some procedures only give Helm and Docker Compose steps. Which do I follow?**

Follow the Helm instructions. The rule for installs managed with Argo CD or `kubectl apply`, which includes Kustomize, is to use the Helm instructions wherever your tool has none of its own.

Where your tool does have its own steps, use those. Applying a change to a running tunnel is one such case. Argo CD has steps to edit the Application, start a manual sync and watch the rollout. For `kubectl apply`, you edit `values.yaml`, render the chart to `rendered.yaml`, and deploy that output with `kubectl apply -f rendered.yaml` or with Kustomize.